**For rotating secrets I've been archiving the old credential and creating a fresh one each time. Is there an in-place way in the Python SDK?**

There is: `client.beta.vaults.credentials.update`. In Claude Managed Agents (beta), this call can change a vault credential's secret values, its `display_name` and, on environment variable credentials, `injection_location`. Rotating an `mcp_oauth` credential (OAuth tokens for an MCP server) looks like this:

```python
client.beta.vaults.credentials.update(
    credential.id,
    vault_id=vault.id,
    auth={
        "type": "mcp_oauth",
        "access_token": "xoxp-new-...",
        "expires_at": "2099-12-31T23:59:59Z",
        "refresh": {"refresh_token": "xoxe-1-new-..."},
    },
)
```

The `auth` object carries the type, the new `access_token` and its `expires_at`, with the new `refresh_token` nested under `refresh`. Archiving and recreating is required for the locked structural fields: `mcp_server_url`, `secret_name`, `token_endpoint` and `client_id`.